**Troubleshooting: "Can my employer see my Claude conversations, and whose rules apply?"**

*Situation.* You use Claude through an account that your organization provides, and you don't know whether your conversation history is visible to the organization or whom to ask about acceptable use.

*Check the plan first.* The answer depends on the kind of account. Anthropic groups Claude for Work (the Team and Enterprise plans) and the Anthropic API as commercial products. Claude Free, Pro and Max are consumer products, and that remains true when an account on one of those plans uses Claude Code. The explanation below covers Claude for Work only. Anthropic addresses the consumer products separately, so don't apply this answer to a personal Pro or Max account.

*Explanation for Team and Enterprise accounts.* Your organization became the "Controller" of its Users' data when it created the Claude for Work account, a role assigned by Anthropic's Commercial Terms of Service. You are one of those Users. As Controller, the organization may access data that its Users submit and may export it, and conversation history is one example of such data. What you write to Claude in that account is therefore data your organization may retrieve.

*Whom to ask.* Take questions about Claude usage policies to your organization's administrators. The organization maintains control over its Users' data, while Anthropic only processes that data on the organization's behalf to provide the service, according to the agreement between the two.